Choosing a Kubernetes resource starts from what the workload needs. An application requiring persistent storage, stable network identities and ordered deployment and scaling is stateful and belongs in a StatefulSet. A log collector, monitoring agent or network plugin is a node-level service and belongs in a DaemonSet. A stateless application, which benefits from rolling updates, rollback and replica scaling, belongs in a Deployment. This mapping is taught by the example Kubernetes Operations skill in the enterprise-devops sample plugin of plugin-dev, in anthropics/claude-plugins-official.